**`key`, `type`, `wait` and the rest: nothing, or one line**

`key` is typical of most tools in the beta computer toolset of the Claude Python and TypeScript SDKs. Apart from `screenshot`, `zoom` and `cursor_position`, each tool method returns either nothing or a single line of text. Claude first gets a brief confirmation (`Clicked.` is the one for a left click), and a returned line comes after it in a separate text block. This TypeScript method, which uses your own `this.display` wrapper, returns nothing.

```typescript
protected override async key(
  ctx: BetaToolsetCallContext,
  input: BetaComputerKeyInput
): Promise<void> {
  await this.display.press(input.text, input.repeat ?? 1);
}
```